**Pinned agent and skill references in `ant apply`**

A pinned reference is what `ant apply` (`ant` CLI 1.30.0 or later) produces when a file names a Claude API agent or skill by relative path: the reference is fixed to the version the command just applied. In a deployment file, for instance:

```yaml
agent: ../agents/reviewer.md # sent as {type: agent, id, version}
```

Editing `reviewer.md` and applying updates the agent and, in the same run, everything that references it. Skills referenced by path behave the same way.